Best-of-three sampling, where one call returns three candidates to pick from, cannot be done in a single request to Claude through Anthropic's OpenAI SDK compatibility layer. The layer lets OpenAI SDK code test Claude models, and each response from it holds one choice. A request that asks for three is rejected with a 400 error, as is any count other than 1. The setting to fix is `n`, whose only valid value is 1.